Having the Anthropic SDK's tool runner execute tools from your own Model Context Protocol (MCP) client requires converting them to Claude API tools first. Python does this one tool at a time with `async_mcp_tool`. Here, inside an async function, `client` is an `AsyncAnthropic` instance and `mcp_client` is an initialized MCP `ClientSession`:

```python
tools_result = await mcp_client.list_tools()
runner = client.beta.messages.tool_runner(
    model="claude-opus-5-6",
    max_tokens=1024,
    messages=[{"role": "user", "content": "What tools do you have available?"}],
    tools=[async_mcp_tool(tool, mcp_client) for tool in tools_result.tools],
)
```

Other languages pair a runner with a helper:

- TypeScript `client.beta.messages.toolRunner()`: `mcpTools(tools, mcpClient)`
- Java `client.beta().messages().toolRunner()`: `BetaMcp.mcpTools(tools, mcpClient)`
- PHP `$client->beta->messages->toolRunner()`: `BetaMcp::tools($tools, $mcp)`
- C# `client.Beta.Messages.ToolRunner()`: `BetaMcp.ListToolsAsync(mcpClient)`
- Go `client.Beta.Messages.NewToolRunner()`: `mcp.NewBetaTools(tools, session)`

Ruby uses `Anthropic::Mcp.tools(tools, mcp_client)`.